After adding AI work to her biology course, a lecturer with 120 students now receives drafts, chat transcripts, and reflections on top of the lab reports. She has been reading every page on weekends and cannot keep it up.

Claude Academy's Teaching AI Fluency course recognizes this situation: AI-enhanced assignments generate an increased volume of content, and managing it requires strategic approaches. The lesson "Designing assignments for AI Fluency" offers four practical strategies: using detailed rubrics, emphasizing peer review, conducting lightning round conferences, and selective sampling of student work. For this lecturer, selective sampling speaks most directly to the weekend reading, because she would review a selection of the student work instead of all of it. She can also write a detailed rubric, give peer review a larger role, and hold lightning round conferences with students.